# Reference by model: where progress updates run

Claude's progress updates, the short status notes that it writes between tool calls, are in beta on the Messages API for nine models. The table starts from the model and shows which platforms list it.

Five platforms share the complete list and appear in the column "Full-list platforms": the Claude API, Claude Models on Google Cloud (Anthropic managed), Claude Models on Google Cloud (Google managed), Microsoft Foundry (hosted on Anthropic), and Amazon Bedrock (bedrock-runtime).

| Model | Full-list platforms | Amazon Bedrock | Claude Platform on AWS | Microsoft Foundry (hosted on Azure) |
| --- | --- | --- | --- | --- |
| Claude Fable 5.2 | Yes | No | Yes | No |
| Claude Mythos 5.2 | Yes | No | No | No |
| Claude Fable 5.1 | Yes | Yes | Yes | No |
| Claude Mythos 5.1 | Yes | Yes | No | No |
| Claude Fable 5 | Yes | Yes | Yes | No |
| Claude Opus 5.6 | Yes | No | Yes | No |
| Claude Opus 5.5 | Yes | Yes | Yes | Yes |
| Claude Sonnet 5.6 | Yes | No | Yes | Yes |
| Claude Sonnet 5.5 | Yes | Yes | Yes | Yes |

Three patterns stand out. Claude Opus 5.5 and Claude Sonnet 5.5 are the only models listed everywhere. Claude Platform on AWS has seven models and omits both Claude Mythos versions. Microsoft Foundry (hosted on Azure) has the shortest list, with three models, while Foundry hosted on Anthropic has all nine.

The two Bedrock entries are easy to confuse. Amazon Bedrock lists five models, and Amazon Bedrock (bedrock-runtime) lists nine.